**Restriction toggle and per-channel spend limit (Claude Tag)**

The restriction toggle and the per-channel spend limit are two controls to add after limiting Claude Tag to specific Slack channels. The toggle controls who can use Claude in the allowed channels. It's under **Access** on the **Slack** page's **Advanced** tab, labeled **Restrict to roles with Claude Tag access** on Enterprise and **Restrict to your organization** on Team, and only an Owner can change it. The per-channel spend limit caps what a channel spends.